# Who does what in computer use

Computer use on the Claude Messages API splits the work between the model and the developer's application. This overview uses `claude-opus-5-6` and the `computer_toolset_20260801` toolset, which isn't currently available in Claude Managed Agents.

**The application opens the exchange.** It adds one entry to `tools` and supplies a user prompt that calls for work on a desktop. This toolset requires no beta header.

```python
client = anthropic.Anthropic()

response = client.messages.create(
    model="claude-opus-5-6",
    max_tokens=1024,
    tools=[{"type": "computer_toolset_20260801"}],
    messages=[{"role": "user", "content": "Save a picture of a cat to my desktop."}],
)
```

Claude Opus 4.7, Claude Opus 4.6, Claude Sonnet 4.6 and Claude Opus 4.5 differ: they offer computer use only through `computer_20251124`, which does need a beta header.

**The model decides whether to act.** `claude-opus-5-6` judges whether operating the desktop would help with the query. If it would, the response has a `stop_reason` of `tool_use` and holds one or more `tool_use` blocks for member tools, the individual actions such as `screenshot` or `left_click`. A `text` block can come before them.

**The application does the acting.** It carries out each requested action, using the block's `input`, on its own container or virtual machine. It then sends the results back as `tool_result` blocks in another Messages API call.

**The model decides whether to stop.** After studying the results, `claude-opus-5-6` either asks for more actions with another `tool_use` stop reason or writes a text response to the user, which ends the task.

The last two roles alternate with no user input. That alternation is called the *agent loop*.